**Q: Claude Code just wrote `.claude/skills/ship/SKILL.md` for me. I figure I need to quit and relaunch before `/ship` works, and then send the file around to my team?**

Neither step is necessary. Once Claude Code has written the `SKILL.md` file to `.claude/skills/ship/`, the `/ship` command is available right away, without a restart. You can run it in the session you already have open:

```
> /ship
```

As for your teammates, the skill is shared with anyone who clones the repository, so there's no file to pass around by hand.